`cache_control`, the marker that sets a prompt-cache breakpoint in a Claude API request, has no bearing on whether replayed thinking blocks stay valid. Preserved thinking's prefix check tests that the conversation before a thinking block is unchanged, and it does not see these markers. Adding one, moving one or removing one, at any place in the request, is not an edit, so a migration report should omit such differences or list them as checked and fine.